**A `410 Gone` from Jira Cloud search**

A `410 Gone` response to `GET` or `POST /rest/api/3/search` means that the endpoint was removed from the Jira Cloud REST API, a change tracked as CHANGE-2046. Calls to `/rest/api/3/search/id` get the same status. The fix given in the `jira-api` skill of Anthropic's Jira plugin (anthropics/claude-tag-plugins) is to move to the one search that remains supported: enhanced search with JQL, Jira's issue query language, at `/rest/api/3/search/jql`, which accepts GET and POST.